**No credential fallback after a failure in Claude Tag**

"No fallback after a failure" is one of the fixed rules Claude Tag applies when bundles carry more than one credential for the same host. Claude picks a winning credential, the one from the narrowest scope that covers the request (channel, then workspace, then **Slack**). If that credential gets a `401` or `403` response, Claude does not retry the request with the next credential. A wider-scope credential is used for requests the narrower one doesn't cover, and it isn't a backup for requests that were rejected.